**Q: In Anthropic's cookbook test of models and effort levels, which setup was cheapest without getting anything wrong?**

Sonnet at medium effort. The Claude Cookbook cost optimization guide (August 9, 2026) swept a Claude API claims adjudication agent down a ladder of models and `effort` settings, with a quality bar of 10/10 on a ten-claim eval. Sonnet at medium held 10/10 in both trials at $0.0500 and $0.0494 per task, or about $500 per 10,000 tasks. The baseline, Opus at high effort, also scored 10/10 but cost about $0.15 per task, or about $1,500 per 10,000. The rungs below Sonnet medium missed the bar: Sonnet low scored 9/10 and 8/10, and Haiku scored 7/10 and 4/10. The winner is specific to that insurance task.